The Legora plugin on the Claude marketplace lets Claude put a question to Legora and get a response in return. Its listing describes that response as a grounded text answer. The answer includes links back to Legora, and three purposes are given for them: citations, source review and auditability. A reader of the answer can use the links to return to Legora and review the sources.